As a beta feature of the Claude API, Linked billing moves the cost of Claude usage inside a developer's product onto the customer's own Claude organization. It is a good match when most of the product's users are already Claude Platform customers with an organization of their own. The developer's side has a prerequisite as well: the developer's organization must pay Anthropic directly, either with prepaid credits or through invoiced billing, before the product can offer Linked billing.